A 3D-printing bureau copied the stock sandbox recipe long ago and added slicing utilities for its part-preparation agent. At upgrade time, its engineer habitually rebuilds that same file untouched and hopes it still matches what the new release expects.

Self-hosted Claude Managed Agents on Kubernetes ships a reference for exactly this check. The new release's archive contains `kubernetes/sandbox/Dockerfile`. Anyone running their own sandbox image compares their Dockerfile against that file, then rebuilds and pushes the image. The comparison uses the copy from the new archive, and it is repeated at every upgrade, since a custom sandbox image adds this step each time. An outdated image can leave the bureau's sessions without features or keep them from starting.